**Project proposal: turning a batch of reports into one table with Claude Managed Agents**

*Goal.* Produce a single table from a set of input documents, using one multiagent session of Claude Managed Agents (beta) defined with the Python SDK. In such a session a lead agent delegates to specialists, and each runs in a separate thread.

*Roles.* A fast extractor writes one JSON file for every input document. A verifier compares each JSON file with the document it came from. The lead applies the verifier's corrections and saves the final table to `/mnt/session/outputs/`.

*Models.* Every agent sets its own `model`, so the roles need not share one. Claude Haiku 5.5 (`claude-haiku-5-5`) is one option for the extractor. The same freedom lets a code-review team run its lead on `claude-opus-5-6` and its reviewer and test writer on `claude-sonnet-5-6`.

*Handoffs.* Files carry the work between stages, since all threads use the container's filesystem. Conversation history is not shared, so the verifier has no record of what the extractor was told. The lead's `system` prompt will require input and output paths in every task: the document and the JSON destination for an extraction, the JSON file and its source document for a verification.

*Roster control.* Only the listed agents should take part. `inline_agents` is set per block, so it is disabled under `subagents` and again under `workflows`:

```python
multiagent={"type": "multiagent_20261001",
            "subagents": {"type": "enabled",
                          "predefined_agents": [extractor.id, verifier.id, {"type": "self"}],
                          "inline_agents": {"type": "disabled"}},
            "workflows": {"type": "enabled",
                          "predefined_agents": [extractor.id, verifier.id],
                          "inline_agents": {"type": "disabled"}}}
```

Here `extractor` and `verifier` are the objects returned by `client.beta.agents.create`.